**Combining conditions in a Linear filter**

Requiring two conditions at once needs no extra operator in Linear, because top-level fields in a single filter object are AND'd implicitly. Explicit combinations are written as `{ and: [...] }` or `{ or: [...] }`. When a condition concerns a related object, such as an issue's team or assignee, it is nested under that relation. The linear-api skill in the claude-tag-plugins repository describes these as the boolean logic and relation filters of the Linear GraphQL API. This filter asks for team key "ENG" and priority 1 together:

```graphql
{ team: { key: { eq: "ENG" } }, priority: { eq: 1 } }
```